# Decision guide: which Zoom Video SDK for Windows class fits the feature?

This guide maps features to the classes listed in the Zoom Video SDK Windows API reference, a file in the partner-built Zoom plugin of Anthropic's knowledge-work-plugins GitHub repository.

**Does the feature work with cameras, microphones, speakers or backgrounds?** Use `IZoomVideoSDKCameraDevice` for cameras, `IZoomVideoSDKMicDevice` for microphones and `IZoomVideoSDKSpeakerDevice` for speakers. A virtual background item is an `IVirtualBackgroundItem`.

**Is it about controlling a camera remotely?** Look among the handler classes. Camera control requests go with `IZoomVideoSDKCameraControlRequestHandler`, and remote camera control goes with `IZoomVideoSDKRemoteCameraControlHelper`.

**Does it involve a password or recording consent?** The handler group covers these with `IZoomVideoSDKPasswordHandler` and `IZoomVideoSDKRecordingConsentHandler`.

**Does it touch proxies or certificates?** Proxy settings belong to `IZoomVideoSDKProxySettingHandler`, and SSL certificate information to `IZoomVideoSDKSSLCertificateInfo`. Both are listed as handlers.

**Is it broadcast streaming?** Four classes apply. The controller is `IZoomVideoSDKBroadcastStreamingController` and the viewer is `IZoomVideoSDKBroadcastStreamingViewer`. Audio and video each have a callback class, `IZoomVideoSDKBroadcastStreamingAudioCallback` and `IZoomVideoSDKBroadcastStreamingVideoCallback`.

**Does it use subsessions?** The subsession kit is `ISubSessionKit`, a subsession user is `ISubSessionUser` and a subsession participant is `IZoomVideoSDKSubSessionParticipant`. Help requests have a separate class, `ISubSessionUserHelpRequestHandler`, which is listed with the subsession classes instead of the general handlers.

**Will it transfer files?** The send interface is `IZoomVideoSDKSendFile`, the receive interface is `IZoomVideoSDKReceiveFile`, and base information about a file transfer is `IZoomVideoSDKFileTransferBaseInfo`.